In Claude for Small Business, `/proposal-builder` produces priced, branded proposals and works with 17 connectors to tools a business already uses: Apollo, Atlassian Confluence, Canva, Docusign, Google Drive, Microsoft 365, MYOB, NetSuite, Notion, PayPal, Intuit QuickBooks, Square, Stripe, Trello, Xero, Zoho Books, and Zoom. An owner can instead upload the voice memo, photos, and a past proposal to use as a template. Claude builds and prices the new proposal from those files, and the owner sends it for signature themselves.